A legal-citation checker passes Claude's replies through a message queue, and the serializer keeps only the fields its author recognized: the reasoning text survives, and an opaque signature string is discarded as noise. The checker uses thinking together with a case-lookup tool.

That serializer breaks a rule of the Claude API. A thinking block holds Claude's reasoning for a turn, and when a client posts tool results, it must include the entire thinking block that accompanied that tool request, unmodified and including its signature. The signature has a purpose: the API uses cryptographic signatures to verify that a thinking block is authentic. The fix is to make the queue carry the block exactly as Claude returned it, with every field intact and the text unedited, and to send it back together with the matching `tool_result`.